# Worked example: integrating three studies and benchmarking the result

Suppose three single-cell RNA-seq studies, each with a `cell_type` column, need a common embedding. The scvi-tools skill in Anthropic's bio-research plugin supplies a function for this, `integrate_datasets(adatas, batch_key="batch", labels_key=None, n_top_genes=2000, n_latent=30)`. It accepts a dictionary that maps batch names to AnnData objects and returns the integrated AnnData along with the trained model.

```python
adatas = {
    "study1": sc.read_h5ad("study1.h5ad"),
    "study2": sc.read_h5ad("study2.h5ad"),
    "study3": sc.read_h5ad("study3.h5ad")
}

adata_integrated, model = integrate_datasets(
    adatas,
    labels_key="cell_type"
)
```

Because `cell_type` is passed and exists in `adata.obs`, the function takes its labelled route. It trains scVI, the unsupervised model, for at most 200 epochs, builds the label-aware scANVI model from it with `SCANVI.from_scvi_model(..., unlabeled_category="Unknown")`, trains that for at most 50 epochs, and stores `X_scANVI`. Had the key been omitted or absent from `adata.obs`, only scVI would have trained, for at most 200 epochs, and the embedding would be `X_scVI`.

For a quantitative measure of quality the skill uses `scib-metrics`, installed with `pip install scib-metrics`:

```python
from scib_metrics.benchmark import Benchmarker

bm = Benchmarker(
    adata,
    batch_key="batch",
    label_key="cell_type",
    embedding_obsm_keys=["X_pca", "X_scVI", "X_scANVI"]
)

bm.benchmark()
bm.plot_results_table()
```

This call names three embeddings, while one run of `integrate_datasets` stores either `X_scANVI` or `X_scVI`, so the function's output does not by itself hold every key in the list.